The issuer URL for agent identity in self-hosted Claude Managed Agents is where you publish the public keys for the tokens that name your agents, and where receivers (MCP servers or gateways) fetch them. Use an `https://` URL with no path and no trailing slash, such as `https://agents.example.com`, on a hostname that you can keep. A static web host works. The address of the Managed Agents server does not, since the server doesn't serve the keys at the paths that receivers fetch.